To let Claude see the method, URL, status, MIME type, and timing of the requests a browser tab made, enable `read_network` in the Claude API's browser use tool. For the tab's log, warning, and error messages, the matching member is `read_console`. Your executor, the code that runs Claude's browser calls, answers either one with text, writing a single line for every entry gathered since that tab was last read. Neither member is offered to Claude until you enable it:

```json
{
  "type": "browser_toolset_20260801",
  "configs": {
    "read_console": { "enabled": true },
    "read_network": { "enabled": true }
  }
}
```